**Why does the hold record store a reason at all?**

*Our Java refresher for Linked billing has `onHold` and `holdReason`. A boolean seems like enough.*

The reason decides which connections you release when a suspension ends. In Anthropic's refresh pattern for Linked billing (Claude Platform OAuth beta), a hold marks a customer connection whose refresh token might have been used, and the reason is `lost` or `invalid_grant`. After a suspension, clear the hold only where the reason is `invalid_grant`. Leave `lost` holds in place, since sending a held refresh token again can end the customer's link.

Field names vary by language: Python uses `on_hold` and `hold_reason`; TypeScript, Java and PHP use `onHold` and `holdReason`; C# and Go use `OnHold` and `HoldReason`.